**`option.WithMaxRetries`, `.maxRetries` and `.max_retries` in Go, Java and Rust**

`option.WithMaxRetries(10)` is the argument that gives a Go client for the Claude API 10 retries. Java and Rust set the same count with a builder step. The higher count suits an async tools loop on the Messages API, in which slow tool calls keep running between requests and a short overload could otherwise end the loop before their results are sent.

```go
anthropic.NewClient(option.WithMaxRetries(10))
```

```java
AnthropicOkHttpClient.builder().fromEnv().maxRetries(10).build()
```

```rust
anthropic::ClientBuilder::from_env().max_retries(10).build()?
```